**Telling each scheduled Managed Agents run what to do**

Every scheduled run in Claude Managed Agents needs something to begin its work, so a deployment's `initial_events` have to hold at least one `user.message` or `user.define_outcome`. A `system.message` is allowed there too, which sets deployments apart from sessions. Alongside those events the developer supplies a `name`, an `agent` given by id or pinned, an `environment_id` and the timing. All of it goes to the deployment creation endpoint:

```
POST /v1/deployments
schedule:{type:"cron", expression, timezone}
```